**Q: I've built plenty of test harnesses for ordinary software, but never one for prompts. What pieces does a setup for measuring Claude prompts need?**

Claude Academy's course Claude with Google Cloud's Vertex AI describes a prompt evaluation framework with three parts:

- **Dataset generation** creates test cases that represent real-world scenarios.
- **Automated scoring** evaluates the outputs using consistent criteria.
- **Performance tracking** monitors improvements across iterations of the prompt.

Together these let you measure improvement systematically. For a prompt that writes athlete meal plans, the test cases would supply inputs such as height, weight, goal and dietary restrictions. The scoring would check each output against your criteria, and the tracking would show how scores move as you revise the prompt.